Claude Design, the feature for creating designs, prototypes, and interactive microsites through conversation with Claude, supports export in four formats: HTML, PDF, PNG, and ZIP. Beyond file export, it offers two other ways to move a generated design onward, which are hand-off to Claude Code and sending the design to partner tools.